**Message merging and the spacing of async results**

Message merging on the Claude Messages API turns consecutive `user` messages into one. This affects async tools, where a single call receives a first `tool_result` with `status: "running"` and more results afterward. Any two results for the same call need a response from Claude between them, and back-to-back `user` messages don't provide that separation. If output becomes ready while a request is in flight, keep it until the response to that request has returned, then place it in the following message.